An operations engineer at a logistics firm keeps a spreadsheet of the company's Claude environments. Each row holds an ID, and whenever someone asks what a given one is called or when it was set up, she digs through old chat messages to find out.

The Claude API answers that question with one request. Its Get Workspace endpoint, part of the beta organization workspaces API, retrieves a single Workspace by its ID:

```
GET /v1/organizations/workspaces/{workspace_id}
```

She replaces `{workspace_id}` with an ID from her spreadsheet and sends the request. The method is GET, and the result describes that one Workspace as a `BetaWorkspace` object. In the example response, that object carries fields such as `name` and `created_at`, which are the two details her colleagues keep asking about.